Keeping spend on Claude visible, predictable, and under the customer's control was the second planned topic of a technical session that Anthropic scheduled for November 12, 2026. That part was to show Microsoft Foundry and Claude working together toward those aims. Ahead of it came a starting topic at the level of the single request: the choices on each Claude API call that bring cost down. The session's title was "Claude in Microsoft Foundry: control the cost, prove the value."